CONTRIBUTING.md in anthropics/claude-code-playground gives Anthropic staff an explicit prohibition on automation aimed at the public repository. The instruction reads: "Do not add CI jobs, bots, webhooks, hooks or scheduled tasks that push to, or open pull requests against, the public repository." It sits in the same paragraph that describes publishing as a manual process carried out by a maintainer.